**Why other open workbooks stop recalculating**

You pause recalculation so Claude for M365 can make large formula changes in one file, and the other files open in desktop Excel are paused too. In Excel on the web the effect is narrower, since just the current workbook is covered. A save can also set off a recalculation of the workbook during the pause. All of this is the behavior of Excel's Manual calculation mode, found on the Formulas tab under Calculation Options.